**How to smoke-test a latency-aware Claude agent team**

These steps apply to the Python notebook "Multi-agent teams under latency pressure and budgets" in the Claude Cookbook (September 18, 2026). It needs Python 3.11 or newer, calls the Messages API and defaults to `claude-fable-5-1`. The approach has not been fully tested on Claude Opus 5 and earlier models.

1. **Leave `TASK_TOOLS` empty.** The end-to-end test is one short run that confirms the wiring before you add your own tools. It is a check, not an example task. Without task tools, the agents answer from the model's own knowledge.

2. **Use the supplied `QUESTION`.** It instructs the lead agent to spawn one helper each for quicksort, mergesort, heapsort and timsort. That explicit instruction is there so the run has helper activity to inspect.

3. **Run one arm and read the results.** The pressure arm adds a running clock and a sentence saying that time matters. To test the budget arm, which puts a time budget on the clock line, swap in the commented call.

```python
result = await run_team(QUESTION, latency_pressure=True)
# result = await run_team(QUESTION, latency_budget_seconds=60)
print_summary(result)
show_first_prompts(result)
show_clock_lines(result)
```

4. **Check the summary.** `print_summary` gives the answer, the wall-clock seconds, the budget if one was set, how many helpers were spawned, each agent's tool-call counts and the total task-tool calls.

5. **Check what the agents were told.** `show_first_prompts` prints the opening message of the lead and of the first helper, each with the clock line that followed. Under pressure, both messages end with the time-matters sentence.

6. **Check the clock.** `show_clock_lines` lists every agent's clock lines in order. If none were logged, it prints "No agent was shown a clock in this run."

These readers are deterministic and print only what the run itself recorded.